So that AI agents would record their mistakes and not repeat them, an engineering leader at Anthropic and his team had the agents put together a report each week that included "lessons & missteps." As time went on, he could hand them code changes of growing complexity, and directing their daily tasks took up less of his time. Anthropic recounts his experience in its June 24, 2026 article "Building effective human-agent teams."